**How many peers does `/comps` use, and how are they picked?**

Four to six. The `/comps` command in anthropics/financial-services, Anthropic's repository of financial-services agents and plugins, tells Claude to identify a peer group of 4-6 comparable companies for the analysis. It gives four selection criteria: a similar business model, a similar scale or market cap range, the same industry or sector, and geographic comparability. The requirement appears again at the end of the command, where the first item on the quality checklist to clear before delivery is "4-6 truly comparable companies."